Checking a ticket's status, pulling up asset details, assigning an agent and automating a routine IT workflow can all be requested in natural language from Claude, according to one Claude marketplace listing. Faster issue resolution and smoothly running operations are the benefits that this listing claims for teams. It belongs to the Freshservice plugin, which it describes as an intelligent IT service management agent.